**I upgraded the web search version and searches now run through code. Why?**

*I moved from `web_search_20250305` to `web_search_20260209` on the Claude API, thinking Claude always calls search directly. Did a default change?*

It did. Every version of the web search tool accepts `allowed_callers`, the field that decides whether Claude calls search directly or from code execution. The second route is dynamic filtering, in which Claude writes and runs code that filters results before they enter the context window. On `web_search_20260209` and later versions, `allowed_callers` defaults to `["code_execution_20260120"]` instead of `["direct"]`. To get direct calls on the newer version, set the field yourself:

```json
{
  "type": "web_search_20260209",
  "name": "web_search",
  "allowed_callers": ["direct"]
}
```

Models without programmatic tool calling support need this setting, and the API returns a 400 error without it.